An administrator who must sign off on every Slack channel before Claude replies there has one of four reasons to reconfigure Claude. The others are storing Slack configuration in a repository, aligning behavior across a workspace's channels, and toggling Claude in a single channel. Each is met by adjusting Claude Tag settings. Existing Terraform users do that through Terraform, in place of calling the Claude Tag API, which is a beta limited to Claude Enterprise organizations.